**Glossary: terms behind Claude Tag's signed-JWT credential**

These entries describe the `oauth2_jwt_bearer` credential type in the Claude Tag API, a beta open only to Claude Enterprise organizations. Field names belong in the credential's `auth` object.

**JWT bearer exchange.** Claude Tag builds a JSON Web Token (JWT), signs it with RS256, and trades it for an access token in the way RFC 7523 describes. The resulting token goes into the `Authorization` header of Claude's request.

**`private_key`.** The signing key. It is required and secret, and it has to be an RSA private key in PEM format with no encryption.

**`token_endpoint`.** The required HTTPS URL where the trade happens. An IP address, username, query, or fragment is not permitted in it. Claude Tag makes this call rather than Claude, so the endpoint's host can stay out of `allowed_hosts`, the list of hosts that get the credential.

**`issuer` and `audience`.** Required values for the `iss` and `aud` claims.

**`subject`.** An optional value for the `sub` claim.

**`scope`.** An optional value for the `scope` claim. The JWT is the only place where it is sent. A service that ignores the claim may grant a token with broader or narrower access than you requested.

**`jwt_lifetime_seconds`.** An optional integer for how long the JWT stays valid. Leaving it out gives 300.

**`instance_url`.** A value that some token responses carry, Salesforce's among them, rather than a field you set. When it is present, the host of that URL is the sole recipient of the access token. Unless `allowed_hosts` lists that host, the token is attached to no request at all.